Legal Data Hunter makes a specific claim about where its content comes from. The plugin's Claude marketplace listing says: "Authoritative primary sources only, no scraped web copy." This is the provider's own statement about the legal documents it serves to Claude, which it says are ingested directly from official registries such as EUR-Lex.